**Who does the deadline math in the legal-clinic plugin**

Rules for deadlines differ by jurisdiction and by court, and working out a date autonomously would create a liability that a tracking tool should not own. That is the stated reasoning behind a limit in Anthropic's legal-clinic plugin for law school clinics, in the repository anthropics/claude-for-legal. Counting forward from a triggering event, such as service of a complaint, is left to the student, who applies the governing rule and then enters the date. The tracker that records the date without deriving it is the `/deadlines` skill.